**Java team here. Will we see per-tool spans like our Python colleagues do?**

*Their Managed Agents traces show a span for every tool the SDK executes. We expected the same after turning on OpenTelemetry.*

Those spans come from the session tool runner, which runs tools for a Managed Agents session from within the SDK. The Anthropic SDKs that trace each tool their session tool runner runs are the Python, TypeScript, and Go SDKs. Java isn't one of the three.

With SDK tracing set up, you can still expect spans for the requests your code sends, such as events sent to a session. For Java, check that `opentelemetry-api` is at 1.57.0 or later, since an older version keeps spans from reaching your tracer provider. Tools that the API runs are covered separately, by API tracing.